Someone who gives through Daffy, a donor-advised fund that keeps a person's giving in one account, can check on that giving by asking Claude. Three subjects are covered: the state of the member's fund, the donations made from it, and charities the member might support. The plugin behind this is Daffy MCP, found in the Claude marketplace, whose listing says that with Daffy in Claude "your giving is one question away".